**What `spend_summary` holds at each request status**

In the Claude Enterprise Spend Limits API, a spend limit increase request is a member's ask for a higher limit. Its `spend_summary` field gives an admin the context for a decision, and whether the field is filled depends on the request's `status`.

| `status` | Terminal? | `spend_summary` |
| --- | --- | --- |
| `pending` | No | Normally present and live; `null` if it could not be computed |
| `approved` | Yes | `null` |
| `denied` | Yes | `null` |

For a `pending` request, the summary shows the member's current effective spend limit (the limit that applies to them after inheritance) and their period-to-date spend. Code that reads it still needs a `null` branch, because the computation can fail on an open request. A `null` summary therefore says nothing certain about whether a request is resolved; `status` answers that.

An `approved` request covers three histories: an admin approved it explicitly, some other admin action raised the member's spend limit, or Anthropic support raised a limit on the organization's behalf. A `denied` request has one history, in which an admin declined it.

Terminal describes the request, not the member. After a denial, the member may submit again immediately, since only a `pending` request blocks a new one and a member has at most one of those at a time. An admin also stays free to raise that member's limit directly whenever they choose.

A tool that wants to show the figures behind a past decision has to save them while the request is pending, because resolved requests no longer carry them.